**I'm writing one parser for subscription, trusted-device and MCP tunnel events from the Compliance API. Which fields do they have in common?**

In the response from `GET /v1/compliance/activities`, activities such as `subscription_started`, `trusted_device_enrolled` and `tunnel_created` share six fields.

`actor` is included on each one and takes one of 12 actor types, among them `APIActor`, `UserActor` and `UnauthenticatedUserActor`, so your code needs to handle several actor shapes.

`type`, `id` and `created_at` are optional. The default for `type` is the activity's own name, for example `tunnel_created`.

`organization_id` and `organization_uuid` are optional and also nullable, so each may be missing or `null`. Beyond these six, each activity type adds its own fields, such as `tunnel_id` or `trusted_device_id`.